**Summarizing model: threshold versus on-demand compaction**

Threshold compaction and on-demand compaction are the Claude API's two server-side forms, and they choose the summarizing model differently. The threshold form always uses the model named in the request. An on-demand request (beta `compact-2026-09-04`) is allowed to name another supported model. That freedom has a condition: thinking in kept turns stays valid only if each compaction request since the thinking was produced ran on a model with preserved thinking, a group that includes Opus 5.5+, Sonnet 5.5+ and Claude Haiku 5.5.